**Where to put a runbook, style guide or review checklist for Claude**

A team with a long review checklist should link it in the Slack channel or keep it in a repository Claude has read access to. The documents that onboard a new person serve as context for Claude in the same manner. Restating them as saved instructions is a poor fit, since lengthy entries push out the other notes. Brief, stable facts, as opposed to an ongoing record of events, are what Claude Tag memory is suited to hold.